A skill description containing angle brackets could be written to look like Claude Code's own internal formatting. To prevent that for skills downloaded from a claude.ai account, Claude Code escapes those brackets in any skill-supplied display text that reaches Claude. Control characters are also stripped from the display text a synced skill provides. Both steps make up the sanitization of a synced skill's frontmatter display text, available from Claude Code v2.1.228 onward.